**The dispatcher's cert in our self-hosted Claude Managed Agents Kubernetes install is nearing its end date. Is there a special renewal command?**

You reuse part of the install. Return to the installation step titled "Create the sandboxes' namespace and certificate." Run its `openssl` command again, followed by the two `kubectl` commands that come after it. Finish by restarting the dispatcher, the deployment in the `cma` namespace that polls the server and gives each session a sandbox pod:

```bash
kubectl -n cma rollout restart deployment/cma-dispatcher
```

The dispatcher's certificate is valid for 825 days, and you need to complete this procedure before it expires. Renewing the environment key is a different task with its own 365-day lifetime.